Passport & ID Photo is a plugin listed in the Claude marketplace at claude.com/marketplace/plugins/passport-id-photo. It makes a passport or ID photo, and the picture it works from is a photo in the user's MegaScenes library. According to its listing, the plugin does not retouch the face.